**The path from `requires_action` to `budget_reached`**

`requires_action` can be the first idle reason seen when a Claude Managed Agents (beta) session with async tools is at its budget, the spend cap set at creation. After you send your confirmation or tool result, the session can return to `running` without making any model request. It then goes idle again, this time with `budget_reached`.